**Getting more intelligence at similar cost from a coding agent**

A coding agent on the Claude API can do better work for about the same spend if consulting a stronger model cuts the number of tool calls and shortens the conversation. Placement decides much of the gain. The first consultation should come early, after the executor (the model doing the work) has made a few exploratory reads. Hard tasks also warrant a last one after files are written and test output is visible. These consultations run through the advisor tool, in beta under `advisor-tool-2026-03-01`.